`enabled_events` is the array that sets which event types a Claude API organization webhook endpoint receives. It must list at least one of seven values:

- `external_key.failed`
- `external_key.recovered`
- `external_storage.failed`
- `external_storage.recovered`
- `user_profile.enforcement_action_opened`
- `user_profile.enforcement_action_resolved`
- `user_profile.program_status_updated`

The array is a required body parameter of `POST /v1/organizations/webhooks`. That operation is in beta and returns `404` unless the request includes `anthropic-beta: webhooks-2026-10-07`.